**Giving an existing session an MCP server in Python**

To connect an existing Claude Managed Agents session (beta) to the MCP server at `https://mcp.linear.app/sse`, declare the server in `mcp_servers` and point an `mcp_toolset` entry at it by setting `mcp_server_name` equal to the server's `name`. Both arrays replace the session's current ones, and the session has to be `idle`. In the Python SDK, the method for this is `client.beta.sessions.update`, with `client` as the SDK client:

```python
client.beta.sessions.update(
    session.id,
    agent={
        "tools": [
            {"type": "agent_toolset_20260401"},
            {"type": "mcp_toolset", "mcp_server_name": "linear"},
        ],
        "mcp_servers": [
            {"type": "url", "name": "linear", "url": "https://mcp.linear.app/sse"}
        ],
    },
)
```